**What each requirement does when self-hosting Claude Managed Agents with Compose**

To call models, a self-hosted Claude Managed Agents server needs a Claude API key from the Claude Console. The stack's files come from the release archive. Building and starting the containers takes the newest Docker Engine and its Compose plugin, invoked as `docker compose`; the older `docker-compose` is not the right tool. On the Docker machine, `openssl` generates the stack's secrets, and chatting with an agent from the terminal is the job of the `ant` CLI.